On the Claude API, $16 USD per million input tokens and $80 USD per million output tokens is the fast mode rate for both Claude Fable 5.2 and Claude Mythos 5.2. That is twice what Claude Opus 5.5 charges in fast mode, which is $8 USD for input and $40 USD for output. Each model supports the mode in Messages API requests, where the setting that selects it is `speed: "fast"`.